Investigating a defect can go ahead in draft form before its nonconformance report (NCR) is signed off, but nothing customer-facing can. The dividing line is a single value on the record:

```yaml
approval_state: approved
```

With `draft` or `rejected` there instead, customer-facing output is blocked while the draft investigation remains allowed. The skill that applies this rule is `root-cause-capa`, following the NCR contract of the claude-for-manufacturing plugin in the GitHub repository anthropics/claude-plugins-official.